To manage a service account's membership in an Anthropic workspace as code, declare the membership in a Terraform configuration: name the account, the workspace and the role the account should hold. The Anthropic Terraform provider, which is public beta software with the source address `anthropics/anthropic`, supplies a resource for this job. That resource is called `anthropic_workspace_service_account`.